`config.py` holds the configuration of a breakout in anthropics/agent-sdk-workshop, the workshop repo for the Python Claude Agent SDK. A breakout is an exercise in which attendees build an agent out of pre-built tool and sub-agent libraries. When adding one, the author fills `config.py` with starting values for three names: `TOOL_CATEGORIES`, `SUBAGENTS` and `SYSTEM_PROMPT`. This is step three of six, done once the template has been copied and the mock data JSON is written.